If a Claude organization uses single sign-on (SSO), its Identity Provider handles member provisioning and there is no shareable joining link to hand out. On a non-SSO Claude Enterprise plan the link starts switched off until an admin turns it on under Organization settings > Organization and access. A newly created Claude Team organization starts with it switched on. These three cases define the availability of invite links.